A help desk technician keeps getting asked which devices and queues a given agent has in Zoom Contact Center. She wants a lookup page that displays this without changing anything.

The classic OAuth scope for it is `contact_center_user:read:admin`, which the Zoom plugin for Claude describes in `classic-scopes.md` as viewing all contact center users' details. Seven APIs are associated with it: Get a user's profile, List users' profiles, List user's devices, List user's queues, List user templates, List users of a skill and Get an inbox's users. Her page can call List users' profiles to build the directory, then Get a user's profile, List user's devices and List user's queues for the chosen agent. If a supervisor asks who holds a certain skill, List users of a skill is under this same user scope, as is Get an inbox's users.